# Dividing CMEK setup between a cloud administrator and a Claude administrator

Setting up a customer-managed encryption key (CMEK) for Claude touches both Google Cloud KMS and Claude's own settings, and two different people may do the work. This plan assumes that the key already exists.

**What changes hands**

| From | To | Item |
|---|---|---|
| Claude administrator | Cloud administrator | The Anthropic organization ID |
| Cloud administrator | Claude administrator | The key's full resource name |

**Cloud administrator.** Add the organization label, `anthropic-org-<ORGANIZATION_UUID>` set to `true`, with the ID in lowercase. The labeling command asks for a project ID, location, key ring name and key name, and all four sit in the key's full resource name. Skip key creation and move on to granting Anthropic's service account access.

**Claude administrator on Claude Platform.** In the Claude Console, add the key with a display name, provider and resource name. Verify it next, and attach it to a workspace last. The attachment is irreversible. The Admin API can script these steps instead.

**Claude administrator on Claude Enterprise.** In claude.ai, go to **Organization settings**, open Data and privacy, find **Encryption keys** and click **Add key**. Supply a **Display name**, choose **Google Cloud KMS**, and confirm that you have read the CMEK documentation. Adding the key can't be undone, and it turns off or changes some features for all users, so run any trial in a separate organization.

**A shared checkpoint.** Both products show an **Organization label** in the dialog box for adding the key. Confirm with the cloud administrator that the key carries it. Then paste the resource name into **Key resource name** and click **Add**.